**The one-time question about switching models automatically**

During an interactive Claude Code session, a safety classifier may flag a request and Claude Code may then ask whether it should switch models automatically in the future. Close that question without answering, and nothing is stored, so it returns the next time a flagged request would switch models. Answer that you want to remain on the current model, and the stored value is `false`, equivalent to the **Ask each time** option. Answers land in user settings under `switchModelsOnFlag`, and the question appears only while that key is unset.